Conducting interviews and writing job descriptions are professional tasks where ethical, unbiased content is crucial. When the recruiting platform Braintrust compared several large language models, its team judged that one of them excelled at producing such content. That model family was Claude, which Braintrust selected for its performance, its ethical AI capabilities and its fit with the company's tech stack, as Anthropic's case study recounts.